**How to shortlist a partner for building evals from Claude agent traffic**

OpenTelemetry traces from the Claude API and the Anthropic SDK can be turned into evals, meaning tests of model or agent quality built from real traffic. A trace records one request, and its spans record steps such as model requests and tool uses. The steps below narrow Anthropic's partner platforms for a team running Claude Managed Agents.

1. **Begin with the partners whose descriptions mention evaluation.** There are five: Splunk, Langfuse, Databricks, Arize AI and Amazon CloudWatch Omni.

2. **Compare what each description pairs with evaluation.** Amazon CloudWatch Omni spans building, observing, evaluating and optimizing agents. Splunk combines observing and evaluating agents with securing them. Arize AI brings observability and evaluation for AI into one unified platform.

3. **Consider agent-focused partners described in other terms.** Braintrust is an active observability platform for agents. Raindrop is the partner for agent monitoring and simulations. LangSmith is an agent engineering platform. Their short descriptions do not use the word evaluation, so ask each vendor what it supports.

4. **Separate evals from debugging.** If the real need is finding out why something broke, Sentry is the partner meant for debugging broken code and misbehaving agents, and it also receives Claude traces over the OpenTelemetry Protocol (OTLP).

5. **Turn on API tracing.** Managed Agents turns appear only through API tracing, which requires the Admin permission and is available on the Claude API, Claude Platform on AWS, and Claude Models on Google Cloud (Anthropic managed).

6. **Choose the content mode.** The default, Metadata only, omits model prompts and responses. Full content includes them, which lets you read conversations and build evals from real traces. The receiving platform stores that content under its own access and retention settings, so review them before switching.